Picture a migration in which the current model of a Claude application wrote the expected answers, and a candidate model is graded on how closely it matches them. The candidate earns points for resembling the incumbent, which says little about whether it is better. Grading with a rubric or a pairwise judge is preferable, and having people verify a sample of the expected answers first is the other remedy. `/claude-api build-eval` applies this warning to reference-match scoring against gold from any model being compared.